"Shorten vulnerability and patch timelines" is the fourth project in Michael Moore's Anthropic article "Seven security projects for defenders to start now," dated December 18, 2026. As a first step, a team takes its last 20 critical vulnerabilities and maps where the time went between disclosure and a verified fix in production. It then separates the hours spent working from the days spent waiting for an owner, an approval, a test environment or a maintenance window.